**Reading a `tool_use` block**

A `tool_use` block is the content block in a Claude API response that asks the application to run a client-side tool. Anthropic's Python customer support chatbot, using `claude-opus-5-6`, detects one by checking the type of the last block in the response content. It then reads three fields: `name` is the function name, `input` holds the arguments, and `id` is the tool use ID.

```python
if response_message.content[-1].type == "tool_use":
    tool_use = response_message.content[-1]
    func_name = tool_use.name
    func_params = tool_use.input
    tool_use_id = tool_use.id
```